**`include_archived` on List Sessions**

`include_archived` is an optional boolean query parameter on List Sessions (`GET /v1/sessions`), the Claude API endpoint for listing Managed Agents sessions in beta. Its default is false, which excludes archived sessions from the results. Setting it to true adds archived sessions to the list, as this curl request does.

```bash
curl "https://api.anthropic.com/v1/sessions?include_archived=true" \
    -H 'anthropic-version: 2026-10-21' \
    -H 'anthropic-beta: managed-agents-2026-04-01' \
    -H "Authorization: Bearer $ANTHROPIC_API_KEY"
```